**Worked example: finding a home for a fast Managed Agents workload**

A team is building a refactoring assistant on Managed Agents and wants quicker output. Fast mode, Claude's premium-priced option for up to 2.5x higher output tokens per second, fits the goal. The team works through three steps.

**Step 1: Locate the setting.** Their earlier prototype called the Messages API and put `speed: "fast"` on each request. In Managed Agents, `speed: "fast"` belongs on the agent's model object. (Microsoft Foundry works differently again: `speed` is omitted and the request goes to a deployment of the fast mode model.)

**Step 2: List the Managed Agents options.**

| Platform | Fast mode through Managed Agents |
| --- | --- |
| Claude API | Claude Opus 5.5 (available), Claude Opus 5 (research preview) |
| Claude Models on Google Cloud (Anthropic managed) | Claude Opus 5.6 and Claude Opus 5.5 (available) |
| Claude Models on Google Cloud (Google managed) | Not listed |

**Step 3: Test the team's preferences against the list.** One engineer favors Claude Fable 5.2. Its fast mode, like that of Claude Mythos 5.2, is offered through the Messages API on the Claude API and on both Google Cloud platforms, and neither model appears in the Managed Agents rows. Another engineer suggests the Google managed platform. It offers fast mode for Claude Fable 5.2, Claude Mythos 5.2 and Claude Opus 5.6, through the Messages API alone.

**Result.** Two paths have available status. The agent can use Claude Opus 5.5 on the Claude API or on the Anthropic managed Google Cloud platform, or it can use Claude Opus 5.6 on the Anthropic managed platform. That platform's Messages API covers four models: Claude Fable 5.2, Claude Mythos 5.2, Claude Opus 5.6 and Claude Opus 5.5.